**How many sponsors an MCP candidate needs**

Two colleagues from one company cannot, as ordinary Members or Maintainers, jointly sponsor someone into the Model Context Protocol (MCP) project's membership. A pair of sponsors at those levels counts only when they come from different organizations. Backing from higher on the ladder changes the count: a single Core Maintainer or Lead Maintainer is enough. These two routes are the sponsorship rule for the Member role in the MCP Contributor Ladder, SEP-2148, a Final process proposal dated 2026-01-15.